Suppose a customer's linked workspace (one tied to their user profile and not on Legacy zero data retention) is getting Enterprise Frontier Safeguards (EFS). Don't split the bucket step across calls: a single Claude Admin API request attaches the customer's bucket, turns off Anthropic Human Review, and points `transcripts_storage` at the bucket given in `safeguards_storage`. One result changes the plan and sends you to the Claude Console to create a new linked workspace there instead. That result is `baa_confirmation_required`.